Priya maintains a small Python tool that tags incoming support emails, and her team lead has asked her to try Claude through the company's AWS account. She has never called a model on AWS and wants to know the minimum she has to assemble.

A first request to Claude on Amazon Bedrock has three components. The Bedrock Runtime client connects to the service, the model ID picks the model to run, and the user message carries the text that goes into the model. In Python with boto3, all three fit in a few lines:

```python
import boto3

client = boto3.client("bedrock-runtime", region_name="us-west-2")
model_id = "us.anthropic.claude-haiku-4-5-20251001-v1:0"
user_message = {"role": "user", "content": [{"text": "What's 1+1?"}]}

response = client.converse(modelId=model_id, messages=[user_message])
```

Here the ID is the inference profile for Claude Haiku 4.5, which lets AWS route the request to a region hosting that model. Priya's AWS credentials must already be configured, because the client signs each request with them.